**An expected cache miss right after migration**

A developer replaces `budget_tokens` with adaptive thinking on Claude Sonnet 4.6, leaves the prompt text untouched, and sees the first Claude API request get no hit from the prompt cache. This is expected behavior. What gets cached includes the thinking configuration along with the prompt, so changing `thinking.type` from `"enabled"` (extended thinking) to `"adaptive"` produces a prompt that doesn't match the cached one.